**Logging silently dropped reasoning**

*Experienced with the Messages API. I want an alert when Claude Fable 5.2 thinking blocks get discarded for coming from a different account. Status codes show nothing.*

Status codes won't help, since such a request succeeds. Send the beta header `thinking-binding-controls-2026-08-01`. With it, the response's `input_transformations` lists each block that was dropped because it came from an account other than the sender's or a linked one, marked with:

```text
reason: "organization_binding_mismatch"
```

Alert on entries with that reason. The reporting covers thinking blocks from Claude Fable 5.2 and Claude Mythos 5.2, and it applies on two platforms: the Claude API and Claude Models on Google Cloud (Google managed). It is a beta feature.